# Code review: reading the Delete Invite response

A teammate submitted a Python helper that handles the parsed JSON body returned by the Claude API's Delete Invite endpoint (`DELETE /v1/organizations/invites/{invite_id}`, a beta organization endpoint that deletes a pending invite):

```python
def deleted_invite(body):
    if body["type"] == "invite":
        return body["id"]
    return None
```

**Comment 1: the type check can never pass.** In this response, `type` reports the deleted object type, and for Invites the only value it takes is `"invite_deleted"`. Comparing it with `"invite"` makes the helper return `None` after every successful deletion.

**Comment 2: `id` is the wrong field to read.** The response carries `type`, `invite_id` and `id`, and the last of these is marked deprecated in favor of `invite_id`. Switching changes no behavior, since `id` always holds the same value as `invite_id`. A sample HTTP 200 body shows the match:

```json
{"id": "invite_015gWxCN9Hfg2QhZwTK7Mdeu", "invite_id": "invite_015gWxCN9Hfg2QhZwTK7Mdeu", "type": "invite_deleted"}
```

The revised helper fixes both points:

```python
def deleted_invite(body):
    if body["type"] == "invite_deleted":
        return body["invite_id"]
    return None
```

Given the sample body, it returns `invite_015gWxCN9Hfg2QhZwTK7Mdeu`.